**New to Claude Tag. Are "Bundle instructions" just another name for a channel's instructions?**

They're two separate things. A Bundle is a named set of access, such as connectors, repositories, plugins, credentials and domains, that you attach to Slack channels or workspaces. It can carry its own instructions for Claude, for example "Check the support runbooks before you answer a customer question." That text belongs to the Bundle and is shared by every place where the Bundle is attached.

A Slack channel or workspace has instructions of its own, which you set through Claude Tag settings. Edit the Bundle when the guidance concerns a set of tools, and change the settings when it concerns one channel or workspace. The Claude Tag API is in beta, for Claude Enterprise organizations only.